The sign-out endpoint for Claude Enterprise members, `POST /v1/organizations/users/{user_id}/sign_out` (Admin API, beta), takes two steps that a 200 response does not confirm. It clears the record of browsers where the person chose to skip Claude's two-step verification, so the next sign-in on those browsers asks for the second step again. It also removes the push-notification registrations for the person's phones, desktop apps, and browsers, so that Claude stops notifying them. That removal is asynchronous: it usually finishes within a minute and takes longer in rare cases.